Drivers chat with a support assistant inside a parking app, and the backend reaches Claude through the Claude API using an API key. Nobody stored the conversations, so when a product manager asks for last month's exchanges, the developer hopes the Compliance API can hand them back.

It can't. For Claude API workloads authenticated with an API key, and for Claude Console workloads, the Compliance API exposes administrative and resource events through its Activity Feed, a log of who did what and when. Prompt text and model responses from those workloads are not available through it, because its chat, message, file, and session endpoints serve Claude Enterprise content only.

A single exception exists: a flagged message that the Safety Cases API returns. That does not amount to a general conversation history for the parking assistant.